The `diligence-grid` README in anthropics/claude-for-legal says that counterparty-uploaded contracts routinely contain strings that Excel and Google Sheets would otherwise execute as formulas the moment the deal team opens the file. Its examples are `=HYPERLINK(...)` used for exfiltration and `=cmd|...` DDE on older Excel. Of the agent's CSV outputs, it names the sources CSV, `./out/diligence-grid-<date>_sources.csv`, as the larger exposure, because verbatim quotes are the attacker-controlled surface.